Access to self-hosted Claude Managed Agents is granted on request. Features such as pausing an agent on your own server assume that access is in place. To ask for it, contact your Anthropic account team. A Claude Console organization may hold access already; if you belong to one that does, sign in to the Claude Console at https://platform.claude.com and switch to that organization.